**What's this "prefix check" people mention with Claude Fable 5.2, and what trips it?**

It's a check that runs on every request to `claude-fable-5-2`. It fails when two things happen together: you change `system`, `tools`, or earlier messages partway through a conversation, and you then send thinking blocks back. A request that fails the check receives a 400 error.

For example, editing the text of turn two and resending the conversation with its thinking blocks trips it, and so does swapping the `tools` list mid-conversation. If you're migrating from Claude Opus 5.5 and your code builds the `messages` array itself, test for failing requests before you switch to Claude Fable 5.2.